**Vendor has clean, documented API. Will build-connector code against it?**

No. Under the rule of the build-connector skill in Anthropic's small-business plugin, a documented API found during discovery is context, not a build path, even when it is clean. Claude still looks for one as the third discovery step, because it shows what is technically possible and informs what Claude tells the owner, but finding it never stops the search. The build path is Zapier, or, when Zapier lacks the tool, a scheduled export, which is a report or CSV the system sends on a timetable.